**Where each ID comes from: agents, environments and sessions in the `ant` CLI**

Every step of a Claude Managed Agents workflow in `ant`, the command-line tool for the Claude API, consumes an identifier that an earlier step produced. The commands below carry the `beta:` prefix.

*Agent and environment IDs.* Both resources must exist before a session can start. When they are defined as files in a repository and created with `ant apply`, their IDs are recorded in `claude-lock.json`. That file has a `resources` key, and each entry under it borrows the name of the file it came from (`./agents/summarizer.md`, for instance) and carries an `id`.

A list command is a second way to obtain an agent ID. With `--transform id --raw-output`, a list endpoint prints nothing but IDs, unquoted, one to a line, which suits `head` and `xargs`:

```bash
FIRST_AGENT=$(ant beta:agents list --transform id --raw-output | head -1)
ant beta:agents:versions list --agent-id "$FIRST_AGENT" --format jsonl
```

The first line stores the first agent's ID, and the second uses it to list that agent's versions.

*Session IDs.* A session ID is produced by the create command. The two input flags are named differently: the agent goes in `--agent`, while the environment goes in `--environment-id`.

```bash
ant beta:sessions create \
  --agent agent_011CYm1BLqPXpQRk5khsSXrs \
  --environment-id env_01595EKxaaTTGwwY3kyXdtbs \
  --title "Summarization task"
```

The JSON output includes an `id` such as `session_01JZCh78XvmxJjiXVy3oSi7K`. That value becomes `--session-id` in the two remaining steps: `ant beta:sessions:events send`, which posts a user message, and `ant beta:sessions:events list`, which reads the conversation once the agent has replied. Creating, sending and listing together cover a whole exchange without leaving the shell.